**Comparison: chat first or Claude Code first for non-technical staff**

When PwC planned its internal AI training, it weighed two starting points for business users. Partner Ussama Baggili described both in Anthropic's customer Q&A.

**Starting with chat.** The common assumption is that Claude Code is for developers and too complicated for others to want right away, so non-technical users should begin with chat and later "graduate" to Claude Code. PwC's first plan followed this view and called for training on the Claude chat version.

**Starting with Claude Code.** Baggili considers the chat-first view very limited. In his opinion, beginning with Claude Code is a more optimal and natural path toward more technical work. His position grew out of his own use. He began with coding, the obvious entry point, and then found that much of what Claude Code does well is analysis, meaning working through a problem before any code is written. He concluded that the analysis, once polished, was itself the deliverable, and that changed his view of who should use the tool. He described PwC's aim as getting people to think differently by treating Claude as a capable colleague.

**What PwC did.** The firm ran the training in the Claude Code CLI (command-line interface) within the VS Code editor. The purpose was to build muscle memory for more technical usage, after which trainees could decide for themselves which product they preferred for regular use.

**The setup cost.** Claude Code's installation can be complex where package installations are restricted. Baggili said PwC cut it to a single-line script that installed everything and cleared the security hurdles in advance, so that people could start using it immediately.